A developer at a plant-nursery chain tries to see the company's Claude requests in the same tracing tool as its web store. The plant-care chatbot uses Claude Models on Google Cloud (Anthropic managed), and so far the only record is a log line printed before and after each call.

API tracing became available on Claude Models on Google Cloud (Anthropic managed) on December 15, 2026. It works by export: the API sends spans, the OpenTelemetry records of individual operations, for your requests to a destination that you register.

Setup has one prerequisite and two routes. The person adding the destination needs the `roles/claude.admin` role. With it, they add an OpenTelemetry destination either in the Claude Console or with the Admin API. If the developer lacks that role, a colleague who holds it can register the chain's collector.